Moving the lever closer to the score is one of two fixes for excess build variance in an eval hill-climb on a Claude-powered app. The lever is the thing being tuned, here a prompt that stochastically generates the scored artifact. The other fix is to build each variant K times and compare means pooled over the builds. Either is called for when rebuilds from an unchanged prompt differ by more than one edit could plausibly move the score. Adding reps, meaning repeated eval runs, over one build fixes nothing, since reps cannot see that variance.